# Design note: reviewing 400 supplier agreements with Claude Managed Agents

**Problem.** A procurement team uploads about 400 agreements each quarter and wants one combined report of renewal dates and penalty clauses.

**Option rejected: a roster alone.** In Claude Managed Agents (beta), a roster is a list of agents that the main agent delegates to, each in a child thread. One session holds at most 25 child threads at once, so 400 pieces would have to be fed through in batches. Any task with more pieces than that limit calls for a workflow run.

**Option chosen: dynamic workflows.** The agent writes a workflow, a program that runs many agents in phases and combines their results, and the server executes it in the background as a workflow run. The agent starts a run when its `system` prompt says the task warrants one, which suits many-piece work, parallel work, or a long job that should finish sooner. We track progress by phase and can read every thread of the run.

**Configuration (Python SDK 1.13.0 or later).** Workflows are enabled by default on the `multiagent_20261001` type, but we state the setting explicitly.

```python
agent = client.beta.agents.create(
    name="Agreement Reviewer",
    model="claude-opus-5-6",
    system="You review supplier agreements. When you're asked to review more than a few, start a workflow run that reads them in parallel and combines the findings. Review one or two yourself, without a run.",
    tools=[{"type": "agent_toolset_20260401",
            "default_config": {"permission_policy": {"type": "auto"}},
            "configs": [{"name": n, "enabled": False} for n in ("web_fetch", "web_search")]}],
    multiagent={"type": "multiagent_20261001", "workflows": {"type": "enabled"}},
)
```

**Cost control.** Each agent in a run consumes tokens, so every session gets a budget. The amount is expressed in cents: "500" means $5.

**Platform limit.** Amazon Bedrock accepts only the `coordinator` type, which can't start workflow runs, so this design doesn't apply there.